"The feed went quiet, so I ask again" is how one developer patched a genealogy app whose Claude agent assembles family timelines. Whenever the C# client caught an exception while reading progress, it re-sent the user's request.

That retry is the wrong fix for Claude Managed Agents (beta, under `client.Beta` in the C# SDK). A session's event stream can end or throw before the turn is over, meaning before the agent has finished with the message. A stalled stream throws `TaskCanceledException`. The client should reconnect by opening a new stream on the same session, and it must not send the user message again.

```csharp
var events = client.Beta.Sessions.Events;
using var stream = await events.WithRawResponse.StreamStreaming(session.ID);
// no second BetaManagedAgentsUserMessageEventParams
```

A stream delivers only later events, so the client then reads the session's status and event history to catch up. Both failures need handling: a thrown exception, and a loop that exits without having seen the turn end.